# Design Note: Anatomy of a Skill Shared by Claude Code and Claude Managed Agents

**Context.** A team keeps its Claude Code skills in the repository under `.claude/skills/<skill-name>/SKILL.md`, versioned next to the code. Claude Managed Agents (beta, flag `managed-agents-2026-04-01`) discovers those same skills when a session on an Anthropic-hosted `anthropic_cloud` environment mounts the repository. Self-hosted sandboxes are excluded because they do not clone GitHub repositories. The rejected alternative was to upload every skill to the Skills API and pin versions on each agent, which doubles the work and falls out of step with the first repository edit.

**Directory contents.** A skill may hold more than its instruction file. The `cookbook-audit` skill has three parts:

```
.claude/skills/cookbook-audit/
├── SKILL.md
├── style_guide.md
└── validate_notebook.py
```

`SKILL.md` carries the frontmatter and instructions, `style_guide.md` is a reference file that the instructions point at, and `validate_notebook.py` is a script that the instructions run.

**File header.** `SKILL.md` begins with YAML frontmatter holding `name` and `description`, and the instructions come after it.

```
---
name: cookbook-audit
description: Audit an Anthropic Cookbook notebook based on a rubric. Use whenever a notebook review or audit is requested.
---
# Cookbook Audit
...
```

**Writing the description.** The agent's model, such as `claude-sonnet-5-5`, matches requests against `description` to decide whether to open the file, so the field should work as a trigger with two parts. In the example, the first sentence states what the skill does (audit a notebook against a rubric), and the second states when to reach for it (whenever a review or audit is requested).